Combining Brex's own domain knowledge with best practices from outside the company is a use that Anthropic's October 2025 article highlights for the agentic coding solution Brex adopted. Content designers used it to build technical tools, and data analysts used it to widen access to data. Given that breadth, Brex engineering lead Hércules Gimenes described Claude Code as an "everything tool."